Subagent rows in Claude Code have used only the default look since version 2.1.323, because that release took out the setting that affected them. Users whose settings files still contain the old key do not need to delete it for those files to load, since they load as before. The removed setting was named `subagentStatusLine`, and the Claude Code changelog lists it as removed in 2.1.323.